Environment variables set on a Claude Code cloud environment are read by each cloud session into ordinary environment variables, which the commands Claude runs can read. Some variables are exceptions. `OTEL_*` variables are one: Claude Code keeps them for its own telemetry export. Model provider credentials are another: an Anthropic-hosted environment keeps variables such as `ANTHROPIC_API_KEY` away from commands. These two are examples of the exceptions rather than a complete list.